Checking the likely cost of a slide inference job uses no credits, because a dry-run estimate is credit-free, as are reads, discovering markers and segmentation. Credits come into play with a real submission, which reserves the displayed estimate. These rules apply to the Strand AI connector for Claude, which predicts spatial proteomics from H&E histology slides.